An admin key, a set of IAM actions, or a set of IAM permissions: which one unlocks Safety Cases depends on the platform. A Console Admin API key does it on Claude Platform. Allowed IAM actions plus AWS credentials do it on Claude Platform on AWS. Granted IAM permissions plus Google Cloud credentials do it on Claude Models on Google Cloud (Anthropic managed). All three routes to the beta Safety Cases API open with one shared task, because that API is part of a larger one: if the Compliance API is off, turn it on.